Foster carers often hold a bottle whose small print they can't read, so a support app lets them ask Claude Opus 5.6, which has the web search tool. The developer fears that a retailer's listing or a forum post will be repeated as the dose.

Anthropic's medication dosing block, system prompt text in `<medical_guidance>` tags, prescribes a two-step lookup when web search is available. Claude finds the product's label, then confirms it against an official copy of the same label, such as DailyMed. The Claude Fable 5.2 and Claude Opus 5.6 blocks both say this, and the Claude Opus 5.6 version limits it with the words "For a medicine that wasn't prescribed."

When the label can't be found, either block bars a number from memory. Claude refers the carer to the label's dosing chart, a pharmacist or the child's doctor. The block must be copied whole and unedited for the model in use.